**Four myths about speeding up a Claude API application**

These corrections follow the ground rules of `/claude-api latency-optimize`, the claude-api skill's workflow for reducing time per completed task. An eval is the project's test of answer quality.

**Myth: caching is always a win.** Caching, streaming and limits are tested like anything else. Every workload differs, so none of them counts as a win until the eval shows that quality held and a measurement on that workload shows a shorter wait.

**Myth: a change that adds no cost carries no risk.** The phrase "adds no cost" describes the dollars spent. It makes no promise about the answers. Before the eval confirms it, nobody can call such a change free, safe or incapable of altering output.

**Myth: an experienced developer can quote limits and prices from memory.** Availability, parameters, headers, limits and prices can all change. The workflow takes them from a page fetched during the current session. Its own guide is not the authority either: each latency lever points to a row in the skill's list of live sources, and when a fetched page disagrees with the guide, the page wins.

**Myth: the workflow is a rigid procedure that must be run from start to finish.** Only six ground rules are fixed, and they are fixed because they protect the result. They hold under any working style. The user chooses everything else, including which changes to consider, the depth, the frequency of check-ins, the form of the answer and the stopping point. Asking for a single link is as proper a use as ordering an unattended search.